**SuperLawyer From Architecture to Expansion Plans**

Anthropic's case study on Law&Company describes how SuperLawyer, the South Korean company's Claude-powered AI legal assistant, was built and grew. The stages below carry no calendar dates.

**Building the foundation.** Law&Company began with a flexible architecture that could host various AI models. The design made system prompts easy to update and let the team experiment with diverse data implementations. This initial development demanded significant effort.

**Adding Claude.** With the framework in place, implementing Claude turned out to be straightforward. Work on the integration did not stop there, because the team kept fine-tuning Claude's system prompts to optimize performance against its standards.

**Early scaling trouble.** User numbers surged, and the platform initially ran into scaling challenges that required higher API usage limits. Law&Company resolved the problem quickly with support from Anthropic's customer service team, which allowed it to maintain service reliability.

**The first 180 days.** SuperLawyer drew 6,000 users in this period, a figure the case study puts at 20% of the lawyers practicing in South Korea.

**What was planned next.** Law&Company sees AI as key to democratizing legal services in South Korea. Building on SuperLawyer's results, it planned to extend Claude's capabilities across its product suite. Two products were named in that plan: LawTalk, its legal portal with 1.3 million monthly visitors, and Big Case, its legal information service.